CNA TAIWAN NEWS, a connector in the Claude marketplace for the database of Taiwan's CNA (中央社), includes four search tools for photos and video. One is `cna-photo-search`, and the remaining three are `cna-video-news-search`, `cna-newscast-search` and `cna-video-footage-search`. The connector's listing reports that its data includes more than three million news photos.